**I keep seeing "ADMET" on the Inductive Bio plugin page for Claude. I'm new to drug discovery, so what does it mean, and what do these models predict?**

ADMET is an acronym for five things: absorption, distribution, metabolism, excretion, and toxicity. Inductive Bio, whose plugin appears in the Claude marketplace, builds models for these areas. According to its listing, the models predict "the chemical and pharmacokinetic properties that determine whether a molecule can become a viable drug." Put simply, they estimate how a compound is likely to behave on the chemical and pharmacokinetic measures that decide whether it is a realistic drug candidate.